When a Claude Team or Enterprise organization's allowlist or blocklist rejects a plugin marketplace, the wording depends on who tried to add it. A manager syncing a repository through **Sync from GitHub** or **Sync from GitLab** in **Organization settings** is told which repository was refused and by which list. A member working from their plugins page at claude.ai/customize/plugins/yours reads either "Your organization has blocked this marketplace. Contact your administrator." or "This marketplace isn't on your organization's approved list. Contact your administrator to get it approved."